Two adjustments are available at the moment a group chat is enabled in the Claude Code iMessage plugin. If only certain members should be able to trigger the assistant, their addresses are passed as a comma-separated list with `--allow addr1,addr2`. If the assistant should process each message in the group instead of waiting for a mention, the flag is `--no-mention`. Both are options of the `/imessage:access group add` command.